`source_type: "scim"` marks a Claude Enterprise group that an identity provider provisioned and still owns. The Admin API can read such a group, but it returns 400 for an attempt to rename it, delete it or change its membership. The other value, `source_type: "direct"`, marks a group that the enterprise created in claude.ai organization settings or through the Admin API, and every group endpoint supports it.